**Two versions of one conversation**

When an application uses context editing on the Claude API, the conversation exists in two forms. One is the history that the application stores and sends. The other is the edited version that the API produces before the prompt reaches Claude. The stored history stays complete and unmodified, and the application has no need to reconcile it with the edited form. Context editing is in beta and is available on all supported Claude models.

This arrangement keeps the client code small. To have old tool results removed, a Python application sends its full message list along with a beta flag and a strategy type:

```python
import anthropic

client = anthropic.Anthropic()

response = client.beta.messages.create(
    model="claude-opus-5-6",
    max_tokens=4096,
    messages=full_history,
    tools=[{"type": "web_search_20250305", "name": "web_search"}],
    betas=["context-management-2025-06-27"],
    context_management={"edits": [{"type": "clear_tool_uses_20250919"}]},
)
```

In this call `full_history` is the application's untrimmed list of messages. The edit specifies `clear_tool_uses_20250919` and nothing more, which leaves the remaining options of tool result clearing at their defaults.

Where the edit happens also matters for thinking blocks, the `thinking` content in earlier assistant turns. An application that rewrites an earlier turn itself performs a client-side edit, and such an edit can invalidate the thinking blocks of every assistant turn that comes after it. Server-side context management behaves differently: on models with preserved thinking, it never invalidates thinking blocks. An application on one of those models can therefore shorten what Claude receives through context editing while leaving its own copy of the earlier turns untouched.